**`order_by=updated_at` with `after_id`: incremental polling**

`order_by=updated_at` combined with the `after_id` cursor is the way to poll the Claude API compliance endpoint `GET /v1/compliance/apps/chats` by update time. The request omits `user_ids[]`, and each follow-up passes the previous response's `last_id` as `after_id`.

```http
GET /v1/compliance/apps/chats?order_by=updated_at&after_id={last_id}
```

This pattern replaces the deprecated pairing of `user_ids[]` with `updated_at.*` filters, which is rejected with HTTP 400 after 2026-09-22. It returns the same chats across the whole organization in a single request stream.